When several authorization servers and identity providers coexist, an MCP client can be tricked into treating a response as coming from a server that did not issue it. Binding each authorization response to its issuer through an `iss` parameter lets the client detect and reject such responses. Anyone reviewing the security considerations of this mechanism finds them documented in Section 4 of RFC 9207. The Model Context Protocol proposal that applies it as a defense against these OAuth mix-up attacks is SEP-2468, created 2026-03-25.